**Cached tokens at one fifth of the earlier price**

Five million tokens served from the prompt cache cost $5 USD on Claude Fable 5 or Claude Mythos 5, since each million is $1 USD there. After an upgrade, that volume costs $1 USD. The reason is the cache read price of Claude Fable 5.2 (`claude-fable-5-2`) and Claude Mythos 5.2 (`claude-mythos-5-2`, for verified organizations), which is $0.20 USD per million tokens. Because cache read pricing varies from model to model, a cost estimate has to use the rate of the model being called.